Including system audio in a screen share with the Zoom Video SDK for Web requires one extra argument when the share begins. The app gets the media stream, looks up its share element, and awaits `stream.startShareScreen` with an options object. The setting that the Zoom plugin for Claude documents for this is `{ secondaryAudio: true }`.

```javascript
const stream = client.getMediaStream();
const shareElement = document.getElementById('share-element');

// Share with system audio
await stream.startShareScreen(shareElement, { secondaryAudio: true });
```